`os.Open()` returns a file that has a `Name()` method, and the Anthropic Go SDK uses that method when the file is passed directly as an `io.Reader` upload parameter. The SDK does not send the whole path. It takes the part after the last `/` and puts that in the multipart form as the file name. In the upload below, the file name sent to the Claude API is `file.json`.

```go
file, err := os.Open("/path/to/file.json")
if err != nil {
	panic(err)
}
defer file.Close()
fileMetadata, err := client.Files.Upload(context.TODO(), anthropic.FileUploadParams{
	File: file,
})
```